`fetchEnrichAndSaveBrandAds()` is the function that QuickDesign's backend (the BFF) runs inline when `quickdesign spy add` registers a brand in the Spy Brands competitor ad library. It collects ads through the Meta API, with Playwright as a fallback, enriches them with creative previews, and upserts them. This step is what makes the `spy add` call take about 10 seconds.